### Tool runner objects are iterated once

A tool runner object from `client.beta.messages.tool_runner(...)`, a beta helper in the Claude API's Python SDK, supports one pass. Once consumed, it cannot be iterated again. Recovery from a streaming failure such as a `ValueError` for unparseable tool input therefore starts with constructing another runner, so the call sits inside the retry loop:

```python
for attempt in range(3):
    runner = client.beta.messages.tool_runner(
        model="claude-opus-5-6",
        max_tokens=64000,
        tools=tools,
        messages=history,
        stream=True,
    )
    try:
        for stream in runner:
            record(stream)  # application code that updates history
        break
    except ValueError:
        continue
```